# Running commands and editing files in the claude-quickstarts computer-use demo

Bash and python execution in the claude-quickstarts computer-use-best-practices project is sandboxed and has a cap on output. That tool is `computer_use/tools/shell.py`, and the sandboxing uses `sandbox-exec` with the profile stored at `sandbox/default.sb`. File work in the scratch directory, through the operations view, create, str_replace and insert, is handled by `editor.py`. The command `open -a ...` is run by a third tool file, `open_app.py`.